`span.outcome_evaluation_end` reports that the grader in Claude Managed Agents (beta) finished scoring one iteration of an outcome, which is different from the session being done. With `result` set to `needs_revision`, the agent starts another iteration and the session is still running. A drain loop (the client loop consuming the event stream) that exits on this event alone therefore stops too early. It should wait for the idle condition instead:

```javascript
event.type === 'session.status_idle' && event.stop_reason?.type !== 'requires_action'
```